Report-builder, a skill in Anthropic's Small Business plugin, is intended for owners who ask for a report, dashboard, KPI pack, metrics summary or recurring numbers. Its description gives examples such as "sales by location versus last year," AR (accounts receivable) aging, and labor as a percentage of revenue. The word "report" does not have to appear in the request. The description says to reach for the skill even when the owner only names the metrics, and it lists "can you track this every week" among the phrasings that should trigger it.